Some agent workflows run in several phases with only a few large natural checkpoints, and some depend on expensive tool calls. Both need a balance between holding on to context and keeping it under control. The Claude Cookbook published November 24, 2025 places these cases in the medium range of 50k-100k tokens before compaction, the step that replaces conversation history with a summary. A developer applies the range by setting `context_token_threshold` inside `compaction_control` for `tool_runner`, available in the Anthropic Python SDK from version 0.74.1. With Opus 4.6, the advice is to rely on server-side compaction.